How are last month's Facebook ads doing, and which accounts are even connected? A media buyer for a fitness studio wants those answers without leaving his terminal.

The QuickDesign CLI groups Meta deployment and analytics under `meta`. To see what is linked, `accounts`, `pages` and `pixels` show the connected ad accounts, Facebook pages and pixels. `campaigns` lists campaigns and takes an optional `--account`, while `adsets` lists ad sets. Performance analytics come from `insights`, `report` and `radar`; for fresh grades from `radar`, he adds `--compute`. Finally, `settings` shows the stored Meta account settings.

```bash
quickdesign meta accounts
quickdesign meta campaigns
quickdesign meta adsets
quickdesign meta insights
quickdesign meta radar --compute
quickdesign meta settings
```